**What the `wag` vault test and the no-vault test must show**

The `wag` vault, which holds the credential for workload authorization grants (beta) in self-hosted Claude Managed Agents, is tested first by itself. Start a session with only that vault, ask for an MCP tool, and confirm the tool call if it waits. The session's events must contain `agent.mcp_tool_result` with the tool's answer. Then repeat with no vault at all. This time a `session.error` event has to show `no credential is stored` for this MCP server's entry.